**Keeping generated documents on brand**

When every deck, spreadsheet and PDF that Claude produces has to share the same colors, fonts, layouts and messaging, those rules can be packaged as a custom skill: a set of instructions and resources that Claude loads for a specific task. Anthropic's `anthropics/claude-cookbooks` repository on GitHub demonstrates the idea with a fictional company called Acme Corporation. The example is named `applying-brand-guidelines`, and its definition lives at `skills/custom_skills/applying-brand-guidelines/SKILL.md`.